As a Claude Platform feature, thinking across tool calls, which lets Claude reason between tool lookups as in Anthropic's inventory agent tutorial, is rated stable. It is also eligible for zero data retention (ZDR), with restrictions applying to Covered Models. The stable rating holds on the Claude API, Claude Platform on AWS, Amazon Bedrock, Amazon Bedrock (bedrock-runtime), Microsoft Foundry, Claude Models on Google Cloud (Anthropic managed) and Claude Models on Google Cloud (Google managed).